# Choosing connectors for contract review in Claude Cowork

A connector lets Claude work directly with one of your systems. For contract redlining in Claude Cowork, you add a separate connector for every tool that Claude should use, and you control the permissions and access. Pick according to where the paper lives and where the output should land.

| Your situation | Connector | What it does |
|---|---|---|
| The deal runs in an Ironclad workflow | Ironclad | Pulls the counterparty draft and your playbook from the workflow; the clause table and the redline are written to the working folder |
| Draft and playbook sit in a NetDocuments matter workspace | NetDocuments | Reads the incoming draft and the playbook; the clause table is written to the working folder |
| You want earlier turns and precedent considered, and they are in iManage | iManage | Reads the incoming draft, prior redlines and the precedent library from the matter workspace |
| You want edits as tracked changes in Word | Microsoft 365 | Drafts redlines as tracked changes in the Word file and saves to SharePoint |

Among the four, iManage is the choice for prior redlines and precedent, and Microsoft 365 is the choice for tracked changes and SharePoint.

The working folder mentioned in the table is a folder on your own machine. To set it, put the incoming master services agreement (MSA) and your contract playbook together in one folder, click **+ Add folder** in the Claude desktop app, and select that folder. Claude reads its contents and saves the clause table and redlined draft there, next to the original contract.